**Am I right that with the pdf skill's structure-based method, a checkbox needs no offset math and its extracted rectangle is simply copied over?**

Yes. Approach A (Structure-Based Coordinates) in the pdf skill's FORMS.md, from the anthropics/skills repository, tells Claude to use the checkbox rectangle coordinates directly from form_structure.json, the file produced by `extract_form_structure.py` for a PDF without fillable fields. The entry box written to fields.json is:

```
entry_bounding_box = [checkbox.x0, checkbox.top, checkbox.x1, checkbox.bottom]
```

Text fields are handled differently: their entry box is calculated from the label, beginning at the label's x1 plus 5. Direct copying works only for checkboxes that the extraction found, and it detects only square rectangles as checkboxes, so circular ones need visual analysis.